**Q: What's special about the agent configuration in the commerce-agents telecom example?**

A: Both agent configs for the telecom example (the demo carrier ACME Mobile) are in `api/agent_config.py` in Anthropic's anthropics/commerce-agents repository. The shopping config, used by the storefront agent, turns on `enable_disclosures` and keeps the default `domain_rules` on account values rather than replacing them. The merchant config, used by the portal agent, puts the regulated fee fields in `protected_fields`. Those are the telecom-specific settings that the example's README lists for each agent: disclosures and account-value rules on the shopping side, and protected fee fields on the merchant side.